`CreateUserProfile`, `UpdateUserProfile` and `CreateUserProfileEnrollmentUrl` are user profile write actions on Claude Platform on AWS, authorizing `POST /v1/user_profiles`, `POST /v1/user_profiles/{id}` and `POST /v1/user_profiles/{id}/enrollment_url`. CloudTrail treats them as Data events. `CreateWorkspace`, `ListWorkspaces` and `UpdateWorkspace` are workspace administration actions, authorizing `POST /v1/organizations/workspaces`, `GET /v1/organizations/workspaces` and `POST /v1/organizations/workspaces/{id}`. CloudTrail treats those as Management events. Both groups are AWS IAM actions in the `aws-external-anthropic` namespace.